**Need my raw-HTTP poller for Claude Managed Agents events to give up after five minutes total. Python. How?**

Track the deadline yourself with `time.monotonic()` at the loop level and bail out explicitly:

```python
import time

deadline = time.monotonic() + 300
while True:
    if time.monotonic() >= deadline:
        raise TimeoutError("deadline reached")
    if poll_once():  # your own function that fetches session events
        break
```

The library settings won't do this for you. `requests` `timeout=(c, r)` and `httpx.Timeout(n)` are per-chunk read timeouts that reset on every byte, so they don't cap total time, and a trickling connection can block indefinitely. Where you can, replace the hand-rolled HTTP with the SDK's `sessions.events.stream()` or `sessions.events.list()`.